What separates a real vulnerability finding from a pattern match, Anthropic says, is a traced route through the code. A report sent to a maintainer should follow the input from its entry point to the place it is mishandled and on to the place the consequence appears. Anthropic calls this step walking through the code path and includes it among the reporting rules in "Preparing your security program for AI-accelerated offense."